A developer who wants a chatbot that fields product questions, avoids drifting into unrelated subjects, and produces price quotes by calling a tool can find a worked design on Claude Platform. That design is built around a car insurance scenario, where customers ask about coverage and request quotes from Claude. Anthropic publishes it as the customer support agent guide.